Helen, a bookkeeper, heard from a colleague that Claude can now get through sign-in pages using a password manager. She has a Windows desktop at the office and a MacBook at home, and she wants to know which machine and which subscription qualify.

The feature is the 1Password integration for Claude, which lets Claude use logins stored in 1Password during browser tasks. As announced on July 16, 2026, it is in beta in Claude Desktop on macOS, with Claude in Chrome. The plans listed are Pro, Max, Team and Enterprise. For Helen, the MacBook matches the announced platform, since macOS is the one operating system named. She would use Claude Desktop together with Claude in Chrome there, on one of those four plans.